A public-library consortium runs a catalog assistant on the Claude API. Its two developers prefer open tooling: one leans toward a product built on open source, and the other wants something fully managed. Meanwhile they measure latency by grepping logs.

Both preferences match a partner platform for Claude's OpenTelemetry traces. Elastic offers observability built on open source, and Grafana Cloud is a fully managed open observability platform. OpenTelemetry itself is a vendor-neutral standard in which a trace records one request and each span records one step. Claude's spans use attributes from the GenAI semantic conventions, so platforms supporting those conventions recognize them without extra setup.

To send traces from the API, someone with Admin permission adds Elastic or Grafana Cloud as a destination in the Claude Console or with the Admin API. The default Metadata only content mode carries timing, status and token counts, but no prompts or responses.